Reading an entire Slack channel before deciding whether to reply is a behavior that Anthropic announced on August 13, 2026, for Team and Enterprise accounts. The announcement appeared in the Claude changelog and was labeled as a beta. The feature that gained this behavior is Claude Tag, which the changelog described as now reading "the whole channel before it decides whether to jump in."